**How to set up the Python SDK and create specialist agents in Claude Managed Agents**

These steps follow the Claude Cookbook recipe "Multiagent: coordinate a specialist team" (May 3, 2026), in which a coordinator agent directs specialist subagents.

**1. Install the packages.** The recipe requires version 0.121.0 or later of the `anthropic` Python package.

```
pip install -qU "anthropic>=0.121.0" python-dotenv
```

**2. Create the client and define constants.** The `multiagent` config and its event types, including `thread_created` and `thread_message_received`, belong to the Managed Agents beta, so the code stores the beta identifier in a list. Two environment variables can override the models. When they are unset, the agent model and the advisor model (the model the coordinator consults for guidance) both default to `claude-opus-5`.

```python
import os
import anthropic
from dotenv import load_dotenv

load_dotenv()
BETAS = ["managed-agents-2026-04-01"]
MODEL = os.environ.get("COOKBOOK_MODEL", "claude-opus-5")
ADVISOR_MODEL = os.environ.get("COOKBOOK_ADVISOR_MODEL", "claude-opus-5")
client = anthropic.Anthropic()
```

**3. Write a helper that creates one specialist.** A specialist is a full Managed Agents agent made with `client.beta.agents.create`. The call takes a name, a description, a model, a system prompt and a tool list, and it passes `betas=BETAS`. The helper keeps the `id` of the agent that comes back.

```python
def make_agent(name, description, system, tools):
    a = client.beta.agents.create(
        name=name,
        description=description,
        model=MODEL,
        system=system,
        tools=tools,
        betas=BETAS,
    )
    print(f"{name}: {a.id}")
    return a.id
```

**4. Call the helper once per role.** The recipe calls it three times and stores the resulting ids in `prospect_researcher`, `case_study_picker` and `pricing_modeler`. The name, description, system prompt and tools are supplied per call, while the model and beta list are shared.